**`OTEL_EXPORTER_OTLP_METRICS_TEMPORALITY_PREFERENCE` in Claude Code**

`OTEL_EXPORTER_OTLP_METRICS_TEMPORALITY_PREFERENCE` sets the temporality preference for the metrics that Claude Code exports through OpenTelemetry. It takes `delta` or `cumulative`, and `delta` is the default when the variable isn't set. The `cumulative` value is intended for a metrics backend that expects cumulative temporality.

```bash
export OTEL_EXPORTER_OTLP_METRICS_TEMPORALITY_PREFERENCE=cumulative
```